Ledger detail is the name the Dext connector for Claude gives to its features for invoices, aged payables and receivables, fixed assets, journals and wages journals. The group also includes live bank balances, with one condition: they are offered for clients connected to Xero. The connector is built for accounting and bookkeeping firms and only reads these records.